building-syncs is a skill in the Celigo plugin in the Claude marketplace, meant for building Celigo syncs, also labeled Celigo Data Ingestion. A sync is a managed pipeline that replicates many tables from a source application into a data warehouse. The features named for syncs in the plugin's listing include a historical backfill and incremental runs.